A category manager spends his mornings working out why sales dipped, fixing product descriptions and chasing low-stock warnings. He wants help with all of that, but refuses to let software change a price without his sign-off.

The merchant agent in Anthropic's `anthropics/commerce-agents` repository fits both wishes. It explains performance, maintains listings, acts on inventory and order alerts, prices and promotes, and drafts campaigns. Every write it makes is a staged change, and only the host's approval surface, the place in the embedding application where a person approves, applies it.

For the engineers supporting him, the agent's five flows are the skills in `merchant-agent/skills/`. Their job is to implement `MerchantBackend`, found in `merchant-agent/core/merchant_agent/backend.py`, over the company's analytics, catalog, inventory, pricing and campaign systems.